Fast mode is compatible with streaming messages in the Claude API, meaning responses that are delivered piece by piece as the model generates them. Streaming is also the setting in which the benefit is easiest to see, since fast mode raises output tokens per second (OTPS) by up to 2.5x on supported models such as Claude Opus 5.5. The improvement concerns how quickly tokens follow one another in the stream. Time to first token (TTFT) is a separate measure that fast mode does not target, and fast mode requests carry premium pricing.